A bike-share operator prototypes its rebalancing advisor on the Claude API, where dispatchers see brief notes on what Claude is working on. Production will run on AWS, and the developer needs to know whether the notes carry over.

The notes are thinking titles: status lines that a streamed Messages API request receives with `thinking.display` set to `"titles"` and the `thinking-display-titles-2026-12-01` beta header. On the Claude API, Amazon Bedrock, and Claude Platform on AWS, the feature is in beta on the Messages API, and model availability is listed as "All models." Titles work on Claude 4 and later models, with adaptive or extended thinking.

The exception is Amazon Bedrock's `bedrock-runtime` endpoint, which is treated separately and names its supported models explicitly. If the deployment uses that endpoint, the developer checks the chosen model against its list, and remembers that Claude 4.6 and earlier models there might reject the header with a 400 error.